# Briefing: the Mermaid Chart plugin for Claude

**What it is.** Mermaid Chart is a plugin listed in the Claude marketplace, at claude.com/marketplace/plugins/mermaid-chart. Its listing carries an "Add to Claude" link, a short description, a list of tools and a warning about trust.

**What the listing says it does.** The description names three jobs. First, the plugin validates Mermaid syntax. Second, it renders diagrams as high-quality SVG. Third, it displays those diagrams instantly in an interactive UI (user interface), where users can preview them, zoom, and iterate in real time. These are the listing's own claims about the plugin.

**The tools it provides.** Seven tools come with Mermaid Chart. The listing gives their names without describing each one:

1. `display_mermaid`
2. `list_personal_diagrams`
3. `save_diagram`
4. `update_diagram`
5. `repair_diagram`
6. `sign_in`
7. `get_diagram_by_url`

**The warning attached to it.** Below the tool list, the Mermaid Chart page states: "Only use plugins from developers you trust. Anthropic does not control which tools developers make available and cannot verify that they will work as intended or that they won’t change."

That warning bears on both the description and the tool list. The seven names record what the listing shows, but the choice of which tools to make available is outside Anthropic's control, and the tools could change. Anthropic also cannot verify that those tools will work as intended, so the description of validation, SVG rendering and interactive display is best read as the listing's account of the plugin.